A Claude Code session never works toward two goals at once. If Claude is already pursuing a completion condition and you enter a new one, the new condition takes the place of the old. There are no separate commands to learn for setting, checking and clearing, either. All three go through `/goal`: follow it with a condition to set, leave it bare to see the state, or type `/goal clear` to remove the goal.